**I used my Google account to log in to a site in Claude's cloud browser. If I log out of the site itself, am I covered?**

Not fully. When you don't want Claude to stay signed in as you, there are two sign-outs to do: the site, and any account you used to sign in to it. In your case that means Google as well, and the same goes for an Apple account.

Do both while you still have control, before the browser returns to Claude. Handing it back isn't the only way that happens, since closing the panel or hitting the time limit does it too. This applies to the cloud browser, the beta browser on Anthropic's servers for Pro, Max, and Ultra plans.